Written instructions are enough for many custom Claude skills, but a more advanced skill may need Claude to actually run code. Anthropic's document skills do this with visualization tools, file-editing packages, JavaScript/Node.js, and Python with pandas, numpy and matplotlib. A skill author gets the same ability by attaching executable code files, known as scripts, to the skill's skill.md file. Adding them calls for care as a security matter. Claude Code users, and API users working with the code execution tool, have skills in beta.